**Capping simultaneous tool calls from a single reply**

A single reply from Claude can contain several tool calls, and Claude Code puts no cap on how many of them run at once unless you add one. On v2.1.348 and later, the ceiling is set with the environment variable `CLAUDE_CODE_MAX_TOOL_USE_CONCURRENCY`. Placing it in the `env` block of `~/.claude/settings.json` makes it take effect however `claude` was launched:

```json
{
  "env": {
    "CLAUDE_CODE_MAX_TOOL_USE_CONCURRENCY": "2"
  }
}
```